**The fix for a missing subagent preview is in the instructions**

When users should see a subagent's answer forming on screen, the answer must exist as ordinary assistant text before it becomes a report. In Claude Managed Agents (beta), a report to the coordinator rides `agent.thread_message_sent` and is never previewed, whereas a plain assistant message in the subagent's own thread is. The place to arrange this is the subagent's prompt: instruct it to put the answer in a plain assistant message first, and to report to the coordinator only after that.